Creating a workspace and listing workspaces concern the account rather than any one workspace on Claude Platform on AWS. An IAM statement whose `Resource` is a single workspace ARN cannot authorize such account-scoped operations, even when its `Action` is the full `aws-external-anthropic:*` wildcard. The ARN constraint drops them silently. Anyone reviewing such a policy should treat `CreateWorkspace` and `ListWorkspaces` as not granted, and should count the encryption key actions and the account-scoped telemetry destination actions among the filtered ones too.